**Q: One of our Claude API cost levers swaps out some tool definitions. A reviewer said I'm missing a required reference. Which one?**

You're missing Anthropic's Preserved thinking page. A Claude API cost-optimization plan must consult it whenever any lever edits conversation history, the `system` prompt, or `tools`, and changing tool definitions is the third case.

That page governs which history edits are valid. On models that run the preserved-thinking check, a client-side edit of earlier turns invalidates later thinking. The client-side prune recipes in the platform guide "Optimizing for cost and intelligence" and in the cost-optimization cookbook do not account for this, so they can't substitute for the Preserved thinking page.